A newsletter writer cannot get her latest post to publish, and she also has questions about how she might earn money from her work. She writes on Substack, a self-publishing platform that is a customer of Decagon. Decagon is a customer support platform that uses Claude to create AI agents.

Anthropic's Decagon case study lists three things Substack uses these agents for. They assist writers with platform-specific questions, troubleshoot publishing issues, and explain monetization options. The writer's stuck post falls under the second use, and her question about income falls under the third. The case study presents Substack as an example of a Decagon customer deploying agents that adhere to its own policies and practices.